Three colleagues tell Farah, Owner of a Claude Team organization, that they asked for new services through Claude, and she doesn't know where those asks went. Connector requests, which members send for links between Claude and outside services, appear on the Requests tab of Notifications in Organization settings. If there's a bell at the top of the page, she selects it, then Requests. Organizations with a Home page find them on its Requests tab instead.

For each request, an Owner or Primary Owner can approve it (adding the connector for the organization), decline it, or decline it and block the connector so no one else can request it until an owner adds it. A request for an already-added connector should be declined, because approving fails with "That connector is already installed."